**How to review Claude's work without leaving the Claude Code desktop app**

The redesign of the Claude Code desktop app that Anthropic released on April 14, 2026 brought more commonly used tools into the app, so that a developer can review, tweak and ship Claude's work without switching to a separate editor. One way to use those tools follows.

1. **Arrange the panes.** Every pane is drag-and-drop. Place the terminal, preview, diff viewer and chat in whatever grid matches how you work.
2. **Pick a level of detail.** The app has three view modes: Verbose, Normal and Summary. They run from full transparency into Claude's tool calls down to just the results.
3. **Read the changes.** Go through them in the diff viewer, which Anthropic describes as faster and rebuilt for performance on large changesets.
4. **Run the checks.** Use the integrated terminal to run tests or builds alongside the session.
5. **Look at the output.** The preview pane runs local app servers, and the redesign expanded it so that it also opens HTML files or PDFs inside the app.
6. **Fix small things yourself.** The in-app file editor lets you open a file, make spot edits directly and save the changes.

These steps need not happen in this order. With the terminal, preview, diff viewer and chat arranged together in one grid, you can read a diff while a test run proceeds in the terminal next to it.